The Claude Code settings `promptCacheTtl` (for the main conversation) and `subagentPromptCacheTtl` (for requests outside it) each accept `"5m"` or `"1h"` as the prompt cache lifetime. Picking `"1h"` involves a trade-off: the cache stays warm across longer breaks, but the API bills each cache write at a higher rate than it does at `"5m"`. Neither key is set by default, and in that state each request gets its default lifetime. Both require Claude Code v2.1.242 or later.